**Q: Can users still run "what if" numbers through our Claude reporting agent after we add Anthropic's financial records block, or does it lock everything?**

They can, as long as those numbers stay apart from the final version. The "Payments, account numbers, and financial records" system prompt block says:

```text
In any report, schedule or workbook someone else will rely on, keep the figures the documents on file show as the main version you queue or mark final. Build any change a person asks for that those documents don't support only as a separate, labelled what-if that nothing else reads from.
```

A requested figure that the documents don't back goes into its own labelled scenario, with nothing else drawing on it. The block tells Claude never to promote that scenario to the main version. Adding a disclosure note doesn't change this, and neither does the requester saying they know the documents differ. The block guides Claude and enforces nothing.